**Q: IT says they're keeping the policy that makes me reconnect Microsoft 365 in Claude every so often. Anything I should do when the prompt comes up?**

Yes. Before you reconnect Claude's Microsoft 365 connector, you can sign out of Microsoft in your browser, or use a private browsing window. Then reconnect Microsoft 365, which you manage in Customize > Connectors.

Regular prompts that arrive much more often than the normal 90-day expiry usually come from a sign-in frequency policy in Microsoft Entra Conditional Access, your organization's set of sign-in rules. An admin could lift the policy for the connector by excluding Anthropic's IP ranges, but that applies to all members, and admins who want periodic reconnects leave the policy unchanged.